Network access for an Anthropic Cloud environment falls under one of two policy types, called `limited` and `unrestricted`. In Terraform, there are no settings to inspect inside the `unrestricted` type, because its nested schema has no attributes. Both policy types are read-only blocks under `config.cloud.networking`, which is exposed by the `anthropic_beta_environment` data source of Anthropic's Terraform provider, `anthropics/anthropic`, currently in public beta.